# `caching` and `cache_control` on the advisor tool, compared

An advisor tool definition in the Messages API (beta header `advisor-tool-2026-03-01`) can hold two properties with similar names. The tool lets an executor model, which carries out the task, consult an advisor model, which reads the transcript and returns guidance.

| | `caching` | `cache_control` |
| --- | --- | --- |
| Where it belongs | One of the advisor tool's own parameters | A generic property that any tool definition accepts |
| How it acts | A switch that is on or off | On content blocks, a breakpoint marker |

`caching` turns on prompt caching for the advisor's own transcript across the calls of one conversation. It is `null`, and so off, until it is given an object with `type` set to `"ephemeral"` and `ttl` set to `"5m"` or `"1h"`:

```json
{
  "type": "advisor_20260301",
  "name": "advisor",
  "model": "claude-opus-5-6",
  "caching": {"type": "ephemeral", "ttl": "1h"}
}
```

A developer used to placing `cache_control` on content blocks has no position to pick with `caching`. The object marks no breakpoint, and the server chooses the cache boundaries.

`cache_control` is one of four generic properties that the advisor tool takes like any other tool. The remaining three are `allowed_callers`, `defer_loading` and `strict`.

The transcript that `caching` affects is read by the model named in the tool's `model` field, not the request's top-level model. Advisor calls are billed at that advisor model's rates, and the ID has to be one that pairs validly with the executor, as `claude-opus-5-6` does with `claude-sonnet-5`.